Employees tied up in repetitive tasks, customers departing for competitors that offer better experiences, and compliance that becomes harder and costlier are three prices that financial institutions pay for running operations by hand, in Anthropic's view. Anthropic describes them as hidden and as compounding each year. The three-part list appears in Chapter 02 of its financial services guide to building autonomous AI agents.